**Finding out that REVIEW.md was not applied**

A repository's REVIEW.md may go unapplied during a Claude Code pull request review, for instance if the file is a symbolic link or the pull request is very large. As of September 29, 2026, with Claude Code 2.1.285, such cases were reported. The place that stated REVIEW.md had not been applied was the Code Review check run.